**Worked Example: One Week With Katana Cloud Inventory in Claude**

This example follows an imagined furniture maker that keeps its stock in Katana Cloud Inventory, inventory management software for product businesses. Each step relies on a feature claimed in Katana's listing in the Claude marketplace.

**Monday: paperwork.** The operations manager has a photo of a production sheet, an order email from a customer and a quote from a timber supplier. The listing says that photos of production sheets, order emails and supplier quotes become manufacturing, sales and purchase orders, so she brings all three documents to Claude.

**Wednesday: a component change.** One hinge is being replaced by another. The old hinge appears in many BOMs, the bills of materials that list each product's components. Swapping a component in every BOM is one of the bulk changes that the listing names.

**Thursday: the stocktake.** Staff finish a stocktake, the physical count of goods on hand. According to the listing, a stocktake's adjustments can be posted in one go. The third bulk change it names, restructuring a catalog, is not needed this week.

**Friday: purchasing.** The manager asks about the hinge supplier. For a brand or a supplier, the listing says, the integration gives sales speed and days of cover (how many days the stock should last), followed by the purchase order ready to create.

**Limits throughout the week.** The listing calls the integration permission-aware. The manager sees and changes only what her Katana permissions allow, and a colleague is held to his own permissions in the same way. Neither of them can remove a record, because the listing states that records can't be deleted.